A nightly job that starts failing with status 403 and `permission_error` after network restrictions were saved may be running from an address nobody listed. Adding that address is the fix. Such failures can surface late, because infrequent daily or weekly jobs haven't run yet and because a change needs up to 15 minutes to apply. Continued monitoring is therefore part of turning on IP allowlisting, the beta feature for Claude Platform and Claude Enterprise organizations.